A bootcamp student writing a Python study-buddy bot creates a client object and immediately tries to use it. The program stops with:

```
Not connected. Call connect() first.
```

The Python Claude Agent SDK raises this `CLIConnectionError` when a `ClaudeSDKClient` method is called before the client has connected, or after it has disconnected.

One fix is to connect before calling any other client method:

```python
client = ClaudeSDKClient()
await client.connect()
```

The other is to open the client with `async with`, which connects on entry:

```python
async with ClaudeSDKClient() as client:
    ...  # call client methods here
```

If the same message appears later in a run, the student should look for a call made after the client disconnected, since that raises the identical error.